Before asking Claude Opus 5 about recent events, a developer may want to know how far its knowledge is most extensive and reliable. That point is May 2026, and Anthropic calls it the reliable knowledge cutoff. The model's training data ends in May 2026 as well, a date given under the separate label of training data cutoff for `claude-opus-5`.